`sources.instructions` on a Claude Tag Slack channel object (beta API) is an array of `BetaClaudeTagSettingSource` objects, while the other entries in `sources` hold a single source or null. The array lists each settings level, such as a workspace or the channel itself, that contributes text to the `instructions` setting. Entries run broadest first, matching the order in which their text is joined. An empty array means that no level contributes any text.